**Q: Commercial Legal vs. Corporate Legal plugin for Claude: which handles NDAs, which handles deals?**

NDAs go to Commercial Legal, and M&A goes to Corporate Legal. Both are among the 12 practice-area plugins that Anthropic released for Claude, each built around a specific legal role. The Commercial Legal plugin reviews vendor agreements and NDAs against a team's playbooks, and it routes escalations with a plain-language summary for business stakeholders. The Corporate Legal plugin handles mergers and acquisitions: diligence across the data room, disclosure schedules, board consents and the closing checklist. Corporate Legal can also be configured for board work, public-company governance or entity compliance.